`Anthropic.sln`, the solution file at the root of the Anthropic C# SDK repository (anthropics/anthropic-sdk-csharp), determines what gets built, packed and published. Release automation writes the package versions, meaning `VersionPrefix` and `.release-please-manifest.json`, along with each package's `src/*/CHANGELOG.md`. A new package needs more than a place in the solution, according to CLAUDE.md. It also needs entries in `release-please-config.json` and in the manifest, and a line in the root `CHANGELOG.md`, an index that is maintained by hand.